**Someone on the MCP Discord suggested I write "conformance scenarios." I assumed those sit in the spec repo, but I can't find them. Where should I look?**

They have a repository of their own. Conformance scenarios for the Model Context Protocol (MCP) live in `modelcontextprotocol/conformance` on GitHub, at https://github.com/modelcontextprotocol/conformance. That is separate from `modelcontextprotocol/modelcontextprotocol`, which holds the specification, the docs and the Specification Enhancement Proposals (SEPs).

Writing these scenarios is one of the ways the MCP project invites people to help, along with reviewing SEPs, reproducing bugs and testing SDK release candidates. The work also ties into how the protocol changes: a Standards Track SEP with observable protocol behavior needs a conformance scenario before it can reach Final status.